Picture a car insurance customer who asks a Claude-based support assistant to guarantee that a quoted premium will never go up. Unless the company has authorized the assistant to give that assurance, the assistant should not give it. The same limit applies to any deal or agreement that falls outside its authority. Anthropic recommends that teams build this limit into a customer service deployment, and the guardrail is called avoiding contractual commitments.